The Admin API for Claude Platform offers two IP allowlist operations in beta: reading the list and replacing it. They are meant for the systems that manage an organization's networks, and they act on the same list that the settings page shows in the Claude Console or claude.ai. Switching the allowlist on or off is not among the operations. A person who manages the allowlist, such as an admin or owner, makes that change in settings.